After a dropped connection, a real estate listing assistant never notices the photo-resizing request that the agent made during the gap. A Claude Managed Agents session stream sends only new events, so earlier ones have to come from the history.

For a session with async tools, where calls are answered as their events arrive, the Python client opens the stream first and then lists the history, keeping events that have `processed_at`. It notes all existing results before handling anything, so finished calls aren't run again.

```python
with client.beta.sessions.events.stream(session.id) as stream:
    history = [e for e in client.beta.sessions.events.list(session.id) if e.processed_at]
    for event in history:
        note_result(event)
    if any(handle(event) for event in itertools.chain(history, stream)):
        return
```

`note_result` records the IDs of calls that have results. `handle` skips event IDs it has already seen, processes the rest, and returns `True` when the turn is over.